A podcast-transcription service tested its self-hosted Claude Managed Agents server on Docker Compose, with AWS variables supplying the credential for Amazon Bedrock. The developer is now deploying to Kubernetes and can't find where the server chart takes those variables.

The way a cloud credential reaches the server differs by install:

* **Docker Compose:** You pass each variable and each file that the credential needs to the server.
* **Kubernetes:** The server chart passes no AWS, Google Cloud, or Azure variables. You use your cloud's workload identity instead.

So the Compose approach doesn't transfer to the cluster. The developer creates a service account that carries the cloud's workload identity annotation, which the chart's `values.yaml` names, and sets `server.serviceAccountName` to that account's name. On AWS, the server signs calls with what the AWS SDK's default credential chain finds, and a pod identity is one such credential.